A podcast production assistant starts a long transcription. To keep the chat moving, the developer replies to the tool call with a plain `tool_result` block containing the text "started, check back later." He intends the call to stay open, but that block has ended it.

Async tools on the Claude Messages API distinguish two kinds of result by the `status` field. A running result is a `tool_result` block with `status: "running"`, and it leaves the call open. A final result is any other `tool_result` block, and it ends the call. His placeholder lacked the running status, so it counted as final.

The fix is to set `status` to `"running"` on the immediate reply. When the transcript is ready, the application sends it in a `tool_result` block for the same call without that status.